**Q: I want a `[thinking]` line in my agent's console log so I can follow why it picks each lookup. Which setting gives me something to print there?**

The `display` field inside the Claude API's `thinking` parameter. Set it to `"summarized"` and the thinking blocks (content blocks of type `"thinking"`, which hold Claude's reasoning) have text you can print. In the Python SDK:

```python
response = client.messages.create(
    model="claude-opus-5-6",
    max_tokens=16000,
    thinking={"type": "adaptive", "display": "summarized"},
    tools=[get_record],
    messages=messages,
)
```

Here `get_record` is your tool definition and `messages` is the conversation. Read the text from `block.thinking`. Expect some steps with no such line, because `claude-opus-5-6` with adaptive thinking can skip the thinking block when the next step is obvious.